A product manager who has a problem statement but no spec yet needs a sectioned document that shows which decisions remain unresolved. Producing that document, a product requirements document (PRD) with every open question marked, is a task Claude Cowork handles. The raw material is a folder on the manager's machine holding files the team already uses, for example its PRD template and an earlier PRD, so the draft is built from the team's own documents.